**Q: Can I stash the summary block and splice it in wherever it fits chronologically?**

It has one place: first. For on-demand compaction on the Claude API (beta `compact-2026-09-04`), the first request after the `compaction` block arrives puts it at the front of `messages`, in place of the summarized messages. That request is said to adopt the block. Two layouts are accepted, shown in Python with `block` as the returned block and `kept` as the remaining messages:

```python
# as its own assistant message
messages = [{"role": "assistant", "content": [block]}] + kept

# or as the first content block of the first kept message
kept[0]["content"] = [block] + kept[0]["content"]  # content as a list
```

On every later request, the block stays in first position.